Running Claude without a person starting it calls for fixed limits on what it can touch. One set of limits works like this: no model takes part in detection, Claude is called only once a monitored metric leaves its control band, and a tier held in version-controlled config decides the allowed action. Production access is denied through permissions and managed settings, runbooks are pre-approved, a service owner approves findings, fixes go through ordinary PR review, and every invocation, finding and triage decision gets a timestamped log entry. These are the governance controls of the closing-the-loop play in Anthropic's AI-native SDLC playbook of August 2026.